# Who does what when Claude Desktop on 3P connects to Claude Models on Google Cloud (Anthropic managed)

Connecting Claude Desktop on 3P (third-party inference) to Claude Models on Google Cloud (Anthropic managed) with in-app Google sign-in involves several kinds of permission. In-app sign-in is the method where users authenticate in a browser through an OAuth client that the organization creates, and it requires Claude Desktop 19.28495.1 or later.

**What does each connecting person need?**
The `roles/claude.user` role on the Google Cloud project. Service accounts that connect need it too. The grant is project-wide, so it applies to every workspace in that project.

**When does the Google administrator get involved?**
When the organization limits which apps can access Google data. In that case the administrator opens the Google Admin console, goes to **Security > Access and data control > API controls**, and allows the OAuth client.

**Which access setting should that administrator choose?**
**Specific Google data**, with the four scopes that Claude Desktop asks for by default: `openid`, `email`, `profile`, and `https://www.googleapis.com/auth/claude.api`.

**What is left for the user?**
The user clicks **Sign in with Google Cloud** in Claude Desktop and signs in through the browser. If Google presents the checkbox **See, create, edit, and delete your Anthropic-managed Claude Platform resources**, selecting it is required to complete the sign-in. Claude Desktop then stores that user's Google token on the device.